**How to prepare and maintain your law-student plugin setup**

These steps apply once you have completed the cold-start-interview skill of the law-student plugin in Anthropic's claude-for-legal repository.

1. **Find your profile.** The skill writes it from the template at `${CLAUDE_PLUGIN_ROOT}/CLAUDE.md` and keeps it short, since it concerns one person. Your copy is a plain text file you can open and edit at `~/.claude/plugins/config/claude-for-legal/law-student/CLAUDE.md`.

2. **Connect a research tool if you have one.** Do this before your first IRAC practice or case brief that leans on citations. The skill names CourtListener as a research connector; in Cowork, go to Settings → Connectors. If you have none, the plugin says it flags every citation as unverified, and you cross-check each against your casebook or bar-prep service.

3. **Re-check what is connected.**

```
/law-student:cold-start-interview --check-integrations
```

4. **Start working.** `/law-student:case-brief` takes an opinion and briefs it in the format you use for class. `/law-student:irac-practice` grades an IRAC essay on structure, issue-spotting, rules, analysis and organization, and it does not rewrite what you wrote. `/law-student:outline-builder` builds or extends a class outline in your format, iteratively as you go.

5. **Update the configuration as things change.** For a quick change, edit the file directly. For a full re-interview, run:

```
/law-student:cold-start-interview --redo
```

The skill says students most often come back to three settings: the class list (swapping in next semester's), the bar jurisdiction or exam date, and the learning-style default. That default is either drill-me, where Claude asks and pushes back without giving the answer, or explain-to-me, where it explains first and then checks understanding.